**Starting sessions with a goal and grading criteria**

Some tasks are best stated as a deliverable plus a way to judge it. In the Claude API's beta Managed Agents, the deliverable is written in `description` and the grading criteria in `rubric`, and together they form a `user.define_outcome` event. Placing that event in the `initial_events` of Create Deployment (`POST /v1/deployments`) sends it to each session right after creation, and the agent starts working as soon as the event arrives.